**`EISDIR` or `Not a regular file` when launching Claude Code with settings**

An `EISDIR` reason at Claude Code startup indicates that the settings path you supplied is a directory. If the path leads to a socket, FIFO, or device instead, the output is `Error: Cannot use settings file (Not a regular file (device, FIFO, or socket))` with the path after it. In each case Claude Code refuses the path. Only a regular JSON settings file under 2 MiB works as the argument to `--settings`, the flag behind both errors.